Anthropic's Responsible Disclosure Policy is the policy to consult for technical vulnerabilities that may exist in Anthropic's information systems. Examples include misconfigurations, cross-site request forgery (CSRF), privilege escalation attacks, SQL injection, XSS and directory traversal attacks. Reports of this kind do not go through the Model Safety Bug Bounty Program, whose scope is limited to biological jailbreaks of Anthropic's Constitutional Classifiers.